**`user-profiles-billing-2026-10-01`: optional or required?**

`user-profiles-billing-2026-10-01` is the beta header of Linked billing on the Claude API. For a request that the operator pays for, its status follows `billing_policy`, the body field that chooses the payer. With no `billing_policy` in the request, the header is optional. With `billing_policy` present and `bill_to` set to `"self"`, the header is required. In the Python SDK, it is passed as `betas=["user-profiles-billing-2026-10-01"]` to `client.beta.messages.create`.